**After renaming an API key, the response has no `workspace_id`. Did my update wipe it?**

I updated a key through the Claude Admin API on version `2026-10-21`, and the field is missing from what came back.

**Answer:** Your update erased nothing. API version `2026-10-21` drops `workspace_id` from the API key object everywhere it is returned: list, retrieve, and update. Its replacement is `scope`, which describes what the key is scoped to. The values in `scope` are not the same as the old ones, so check any logic that depended on them, especially comparisons with `null`.

The change is to responses only. When you list API keys, you still filter with `workspace_id`, under the same name as in `2023-06-01`.